Tokens pasted into the opening prompt are how an electric-car charging network's maintenance assistant currently reaches its ticketing tool and a charger status service. The developer would like to stop handling them by hand. Claude Managed Agents provides vaults, referenced by IDs of the form `vlt_*` in a session's `vault_ids` array. They supply two kinds of secret: MCP credentials that auto-refresh, which suit the ticketing tool connected as an MCP server, and `environment_variable` secrets substituted at egress, meaning as traffic leaves, which suit the status service's key. In TypeScript:

```ts
const session = await client.beta.sessions.create({
  agent: agent.id,
  environment_id: environmentId,
  vault_ids: [vaultId],
});
```

The field is accepted only at session creation. An update request that sets `vault_ids` is rejected, so a forgotten vault means creating a new session.